**Does Claude Opus 5.6 get preserved thinking on Microsoft Foundry?**

Only when the deployment is hosted on Anthropic. Microsoft Foundry has two hostings, each with its own Messages API list for preserved thinking, the feature that determines whether Claude can use thinking blocks returned from earlier turns.

- **Hosted on Anthropic:** nine models, namely Claude Fable 5.2 and 5.1, Claude Mythos 5.2 and 5.1, Claude Opus 5.6 and 5.5, Claude Sonnet 5.6 and 5.5, and Claude Haiku 5.5.
- **Hosted on Azure:** four models, namely Claude Opus 5.5, Claude Sonnet 5.6, Claude Sonnet 5.5, and Claude Haiku 5.5.

The Azure hosting therefore leaves out Claude Opus 5.6, along with every Claude Fable and Claude Mythos model.